`plan` mode in the Claude Agent SDK sends a number of calls to `canUseTool`, the callback that handles approvals, but the mode you came from can matter. In sessions whose behavior changes on February 16, 2027, entering `plan` from `dontAsk`, the mode that denies calls needing approval, means Claude Code can deny calls that would otherwise reach your callback.